A marketing writer keeps a list of prompting tips taped to his monitor, and he suspects some no longer matter. He wonders what is worth learning if tips expire.

Anthropic's education team faced the same issue while building Claude Academy. In its August 20, 2026 post, Anthropic said AI changes so fast that mastering features alone won't lead to lasting fluency. It noted that once-useful behaviors like "describe your audience" had become less important with the models that were newest at that time. Where a user once had to say a task was for "colleagues working in legal," Claude would now ask for that information if it was needed for a high-quality output. The team therefore shifted toward broader, more durable mindsets, such as "today's AI is the worst AI you'll ever use" and "verify in proportion to the stakes," which support good judgment as products and features change.